To see what percentage of Claude API input tokens is being read from the cache, open the Claude Console Usage page and look at the "Rate Limit - Input Tokens" chart. That figure, the cache rate, sits beside each hour's peak of uncached input tokens per minute and the input limit currently in force. For generated tokens, each hour's peak output tokens per minute is plotted with the current output limit in a separate chart, named "Rate Limit - Output Tokens".